**Q: How many pages should a proposal be, according to the Small Business plugin's proposal-builder skill?**

It depends on the situation, and Anthropic's skill distinguishes three. Most small-business proposals should run two to four pages. A repeat customer for routine work can take one page; the skill says not to make a customer who has bought the same thing six times read a full proposal. A response to an RFP (request for proposal) runs as long as the RFP requires. There, the skill says, compliance beats brevity, and page limits are usually mandated anyway.